An HTTP link that could have used HTTPS gets a ⚠️ in a Claude Cookbooks link review, meaning it might need attention. A broken or problematic link gets a ❌ and must be fixed, whereas ✅ identifies links that are valid and well-formed. In the case where every link looks good, a brief confirmation is all Claude is asked to give. This three-category report format is specified by the link-review command, `.claude/commands/link-review.md` in the anthropics/claude-cookbooks repository.